**Worked example: removing one view file from a month of Zoom recordings**

Suppose a developer wants to review a user's Zoom cloud recordings from March 2025 and remove the gallery-only file from one meeting. The calls below come from the REST API recordings reference in the Zoom plugin of Anthropic's knowledge-work-plugins repository.

The job touches both of the scopes (named API permissions) that the reference lists as required. Viewing or downloading recordings needs `recording:read`, and deleting them needs `recording:write`.

To begin, the developer lists the user's recordings. The `from` parameter sets the start date and `to` sets the end date, each in YYYY-MM-DD format:

```bash
GET /users/{userId}/recordings?from=2025-03-01&to=2025-03-31
```

Next comes identifying the file. A recordings response includes multiple file types, and four of them are views. `shared_screen_with_speaker_view` combines the screen share with the speaker, `shared_screen_with_gallery_view` combines the screen share with the gallery, `active_speaker` is the speaker view only, and `gallery_view` is the gallery view only. The target here is `gallery_view`, which should not be confused with `shared_screen_with_gallery_view`.

Finally, the developer chooses between two delete calls:

```bash
DELETE /meetings/{meetingId}/recordings/{recordingId}
DELETE /meetings/{meetingId}/recordings
```

The first, which ends in a `recordingId`, deletes a single recording file and is the right one for this case. The second stops at `/recordings` and deletes the meeting's recordings, so it suits a developer who wants to remove those recordings rather than one file.